When a computer still carries its own Claude Code managed settings, for example a leftover `managed-settings.json` file, it ignores the Enterprise Admin Console even after the developer signs in to the organization. One remaining setting is enough to cause this. The developer finds out at sign-in, because Claude Code reports `The organization's settings won't apply on this computer`.